**Q: Does the phrasing of an enterprise-search answer change depending on how solid the evidence is?**

The knowledge-synthesis skill in Anthropic's enterprise-search plugin (anthropics/knowledge-work-plugins) matches wording to confidence. Confidence is high when multiple fresh, authoritative sources agree, and Claude is then told to make a direct statement, such as "The team decided to use REST for the API redesign." Confidence is moderate when there is a single source or the material is somewhat dated. The skill's example for that case names its basis and allows for change:

```
Based on the discussion in #engineering last month, the team was leaning
toward REST for the API redesign. This may have evolved since then.
```